`platform.claude.com/settings/organization` is the first stop for a solo developer whose individual Claude Console account can't create an Admin API key: an organization has to be set up on that Organization settings page beforehand. The step is unnecessary where the company's Claude Console organization exists, as that organization can be used directly. Organizations on the claude.ai Team plan are excluded from the Admin API. These account conditions decide who can call the Rate Limits API, whose endpoints for reading organization limits and setting workspace limits sit inside the Admin API.